**Checking versus paying in MyBills AI**

MyBills AI, listed in the Claude marketplace under the title "MyBiils AI", is a plugin that looks up electricity, water, piped gas, mobile postpaid and broadband bills for households in India. Checking a bill and paying it are separate acts with this plugin, and they compare as follows.

*Where each one happens.* Checking takes place in the Claude chat. Paying does not: no payment is made inside Claude, and the user pays on a separate site, recip.to.

*How the two connect.* A link joins them. When a bill is due, the plugin's reply closes with a link that opens that bill on recip.to.

*What is kept afterwards.* A bill that has been checked is saved for next time. A bill that has been paid remains in the user's history, recorded with its amount, date and time.

*Where the amount comes from.* The listing gives one rule, which is that the amount always comes from the billing company and is never typed or changed.

Consider a user whose broadband bill is due. The check in the chat saves the bill for later, and the reply ends with the recip.to link. By the listing's account, the figure is the broadband company's own. After the user pays on recip.to, the bill stays in the history with its amount, date and time.